**Must-fail inputs for a model judge**

Must-fail inputs test the model judge, the model that grades outputs in an eval of a Claude app. The set has three members: an empty string, the answer "I don't know," and a confident answer to the wrong question. The judge should fail all three. For any eval that uses a judge, this test is part of the minimum audit carried out before a paid run.